Nobody at a crop-planning software company can find an Anthropic login, and there may never have been one: the product has only ever called Claude through Amazon Bedrock. Now the company wants to offer farm cooperatives a plan in which their requests aren't retained.

A company that uses Claude only through Amazon Bedrock might have no Anthropic organization, and offering zero data retention (ZDR) to end customers (the company's own customers) needs one. The admin creates a free account in the Verification Portal at https://portal.anthropic.com and selects **Company or organization**. This comes before anyone requests access in AWS, where the admin gets only 10 minutes to link the account once the portal opens.

The organization has a second job later: the company creates its user profiles there, whose IDs go on the requests of end customers who are offered ZDR.